Seconds after an administrator at an architecture firm switches on single sign-on for the firm's Claude Enterprise organization, an onboarding checklist script reads the setting back. It still sees the old value and marks the step as broken.

The script calls the Compliance API's Security posture endpoint, `GET /v1/compliance/organizations/{organization_id}/security_posture`, which returns an entry for most of an organization's security controls. The endpoint evaluates those controls when it is called, but a change made in the last few minutes might not show in the response. A recent `evaluated_at` timestamp, the field that records when the evaluation ran, does not guarantee that the latest edit is included.

The fix is to treat an immediate mismatch as pending. The script should wait some minutes, call again, and then compare `current_value` with `desired_state` on the `sso_enabled` entry.